Before any user can be issued a JWT signature for a Zoom Video SDK session, a developer needs two things in place: code running on a server to generate the signature, and a pair of credentials. The Zoom plugin for Claude in anthropics/knowledge-work-plugins identifies those credentials as the Video SDK Key and Secret, obtained after signing in to the Zoom Marketplace (https://marketplace.zoom.us/).